`auth.issuers` and `auth.refuse_server_api_key` make up the single sign-on settings of a self-hosted Claude Managed Agents server. Both are file-only: they go in the YAML settings file and have no environment variable. `auth.issuers` has no default and lists the OpenID Connect issuers whose tokens are accepted. `auth.refuse_server_api_key` defaults to `false` and decides whether the server API key is refused on every route. The value `true` needs at least one issuer, and each admin CLI command that takes the key then fails.